**My coding assistant refreshes the first user message with the latest file contents on every turn, then resends the whole history to `claude-sonnet-5-6`. Is that safe?**

It can get the request rejected. When you send thinking blocks (the parts of earlier responses that hold the model's reasoning) back to Claude Sonnet 5.6 after editing earlier turns, the request can return a 400 error. Rewriting the first message is an edit to an earlier turn, and adaptive thinking is always on for Claude Sonnet 5.6, so check whether the history you resend includes thinking blocks. Claude Platform explains why the rejection happens under "Preserved thinking": https://platform.claude.com/docs/en/build-with-claude/preserved-thinking. Read that page before you commit to the refresh-in-place design.